You disabled a Claude Code plugin in `~/.claude/settings.json`, yet it's still on in a repository whose `.claude/settings.json` enables it. Project settings outrank a `false` at user level, so that change has no effect. The opt-out belongs in `.claude/settings.local.json`, and it won't help if managed settings are what enable the plugin. Put the `false` under `enabledPlugins` in the local file:

```json
{ "enabledPlugins": { "deployment-tools@team-tools": false } }
```